**Why does turning thinking off return a 400 after I upgraded to Claude Opus 5.6?**

*I send `{"type": "disabled"}` in the `thinking` field. Switching to `"enabled"` with a budget failed too.*

Claude Opus 5.6 accepts neither value. It uses adaptive thinking, where Claude determines whether and how much to think, even when a Messages API request has no `thinking` field. The same holds for this whole group:

- Claude Fable 5.2, Fable 5.1 and Fable 5
- Claude Mythos 5.2, Mythos 5.1 and Mythos 5
- Claude Opus 5.6 and Opus 5.5
- Claude Sonnet 5.6 and Sonnet 5.5

Each of them returns a 400 error for `"disabled"` and for `"enabled"`. Omit the field or send `{"type": "adaptive"}`. Claude Sonnet 5.5 additionally accepts `"between_tools"` at `high` effort or lower.